Putting one Claude Managed Agents agent in charge of others takes a value that lists them by id, `{"type": "coordinator", "agents": [{"type": "agent", "id": "agent_..."}]}`, placed in the agent's `multiagent` field. Equipping an agent with a document skill from Anthropic uses `{"type": "anthropic", "skill_id": "xlsx"}`, where the id may also be `docx`, `pptx` or `pdf`. A team's own skill is referenced as `{"type": "custom", "skill_id": "skill_abc123", "version": "latest"}`. Both kinds of skill belong in the array named `skills`.